What does a script need in order to pull activity records from Anthropic's Claude Platform over HTTP? First, a credential holding the `read:compliance_activities` scope, which may be an Admin API key or a Compliance Access Key. It goes in the `x-api-key` header, next to the version header `anthropic-version: 2026-10-21`. In cURL, fetching half an hour of activity looks like this:

```bash
curl --fail-with-body -sS -G \
  "https://api.anthropic.com/v1/compliance/activities" \
  -H "x-api-key: $ANTHROPIC_COMPLIANCE_ACCESS_KEY" \
  -H "anthropic-version: 2026-10-21" \
  --data-urlencode "created_at.gte=2026-04-20T07:00:00Z" \
  --data-urlencode "created_at.lt=2026-04-20T07:30:00Z"
```

The method is GET, and the resource at `/v1/compliance/activities` is the Activity Feed of the Compliance API.